**Which finance skill to use in Claude's Small Business plugin**

The Small Business plugin (Pro, Max, Ultra, Team or Enterprise plan) gives Claude skills, which are sets of instructions for specific tasks. Match the job to the skill.

**Bills are due.** Use `/pay-the-bills`. It codes the bills, checks that you have the cash, and lines up the payment run for your OK by running `ap-processor`, `cash-flow-snapshot` and `month-end-prep`. `ap-processor` alone is the narrower choice: it pulls bills from your inbox or uploads, codes them to the right account, and lines up who to pay. Its tools are Expensify, Gmail, Intuit QuickBooks, NetSuite, Notion, Ramp, Xero and Zoho Books.

**Payday is coming.** `/plan-payroll` checks that you'll have the cash, drafts reminders for overdue invoices, and readies the run for you to submit. It runs `cash-flow-snapshot`, `invoice-chase` and `payroll-prep`.

**The month has ended.** `/close-month` closes the books, updates the cash forecast, and writes the close packet for your accountant, using `month-end-prep`, `cash-flow-snapshot` and `report-builder`.

**Taxes are next.** Choose `/tax-prep`, which makes sure the books are closed and then prepares quarterly taxes or a 1099 list for your accountant through `month-end-prep` and `tax-season-organizer`.

**You want numbers to read.** `report-builder` builds a report you describe in plain English, from any data source, and saves it so you can rerun it anytime. `/report-pack` runs those saved reports on a schedule and adds a quick business snapshot, combining `report-builder` and `business-pulse`. For a single page at the start of the week, `/monday-brief` runs `business-pulse` and `report-builder` and covers cash, sales, pipeline, your calendar, and the one thing that most needs you.